**Q: I maintain an MCP server that asks the client's model about plain text, and now I'd like to pass along a photo and a sound clip too. How do I format those?**

Use image and audio content blocks in the Model Context Protocol (MCP) sampling message. A text block has `type` and `text`. Image and audio blocks instead carry the base64-encoded content in `data`, along with a `mimeType` that names the format.

```json
[
  { "type": "text", "text": "The message content" },
  { "type": "image", "data": "base64-encoded-image-data", "mimeType": "image/jpeg" },
  { "type": "audio", "data": "base64-encoded-audio-data", "mimeType": "audio/wav" }
]
```

Since your server already depends on Sampling, plan for its future: the feature is deprecated as of protocol version `2026-07-28`, and existing implementations SHOULD move to integrating directly with LLM provider APIs.